**The four smaller tags in the Zoom plugin's Accounts reference**

The Accounts reference file (`skills/rest-api/references/accounts.md`) belongs to the rest-api skill of the partner-built Zoom plugin, found at `partner-built/zoom-plugin` in Anthropic's knowledge-work-plugins repository. It groups Zoom Accounts API operations by tag. Apart from the Accounts and Dashboards tags, it lists four smaller ones:

| Tag | Operations |
|---|---|
| Data Requests | 5 |
| Information Barriers | 5 |
| Roles | 8 |
| Survey Management | 4 |

Every path in these four tags is relative to the base URL `https://api.zoom.us/v2`.